MAIA, a geospatial research engine for places in the United States, takes questions in plain language. After a user asks, MAIA's agent researches the question and builds the answer as a project, which contains a map and a table. According to MAIA's listing in the Claude marketplace, each answer carries a link to the full map and table in MAIA.